**Sign out everywhere**

**Sign out everywhere** is an action in the Claude admin console that revokes every session and every enrolled device for one member. An admin can use it when a member has lost a device, or had one stolen, that was enrolled in Trusted Devices for Claude Code Remote Control, and the member cannot sign in to deal with it personally. Because all of the member's enrolled devices are revoked, the member afterward re-enrolls the devices they still have.